Rosa manages a three-person software team at a freight brokerage. The team's AI dispatch assistant, built on Claude, has three problems at once: the monthly bill keeps climbing, long jobs pile up too much material for the model to work through, and hard cases need smarter answers. She wants one talk she can send to everyone.

A match is "Getting more out of the Claude Platform," a Code with Claude session. Its description opens with her three concerns: "Cut cost, manage context, boost intelligence." Anthropic says the session shows how to put its latest platform capabilities to work, and it names five of them: prompt caching, tool search, programmatic tool calling, compaction and the advisor strategy.

The session is listed with a recording on claude.com. Rosa can open https://claude.com/code-with-claude/session/sf-getting-more-out-of-the-claude-platform and choose "Watch recording."